A tech lead at a game studio would like to let Claude Code do more on its own, but he wants his rules followed every single time before he steps back.

The "Claude Code: Advanced" workshop from Anthropic treats this concern in its topic "Guardrails you can trust." It covers two Claude Code features, permission modes and hooks. Anthropic describes them as enforcing a user's rules deterministically, "so you can hand Claude more rope without holding your breath." The reasoning is that rules enforced this way let a user give Claude more autonomy.

To learn these features, the tech lead can join one of the workshop's 90-minute hands-on sessions, which Anthropic's Claude Code specialists lead for people who already use Claude Code daily.